A thesis comes back from an advisor with notes attached throughout, and the graduate student wants a list of them showing what kind each one is, what it says and where it sits. Those notes are annotations, and the pdf skill's REFERENCE.md in Anthropic's anthropics/skills repository shows how to extract annotations and forms with pdfjs-dist, the package for Mozilla's PDF.js library.

The example calls `await page.getAnnotations()` on each page. For every annotation, it reads `annotation.subtype` for the type, `annotation.contents` for the content and `annotation.rect` for the coordinates.

```javascript
import * as pdfjsLib from 'pdfjs-dist';

async function extractAnnotations() {
    const loadingTask = pdfjsLib.getDocument('annotated.pdf');
    const pdf = await loadingTask.promise;

    for (let i = 1; i <= pdf.numPages; i++) {
        const page = await pdf.getPage(i);
        const annotations = await page.getAnnotations();

        annotations.forEach(annotation => {
            console.log(`Annotation type: ${annotation.subtype}`);
            console.log(`Content: ${annotation.contents}`);
            console.log(`Coordinates: ${JSON.stringify(annotation.rect)}`);
        });
    }
}
```